A marketing operations lead at a furniture retailer wants Claude to bring sound statistical habits to her weekly numbers, such as describing distributions, spotting trends and checking whether a difference is real. The statistical-analysis skill supplies that guidance. It ships inside the Data Analyst plugin in Anthropic's knowledge-work-plugins GitHub repository, a plugin designed primarily for Cowork, Anthropic's agentic desktop application, that also works in Claude Code. She installs it with two commands:

```
claude plugin marketplace add anthropics/knowledge-work-plugins
claude plugin install data@knowledge-work-plugins
```

The skill covers descriptive statistics, trend analysis, outlier detection and hypothesis testing, and it adds guidance on when to be cautious about statistical claims. Its file is `data/skills/statistical-analysis/SKILL.md`, and the header at the top of that file marks it `user-invocable: false`.